**Finding low-level output in the MCP Inspector web client**

A developer debugging a stdio MCP server who wants to read the process's `stderr` finds it in the Console tab of the MCP Inspector web client. With a server reached over HTTP or SSE, the low-level detail on offer is different: raw HTTP status, headers and bodies, presented in the Network tab. Seeing just one of these tabs is expected behavior, since Console and Network are never displayed at the same time.